A supervising attorney at an insurance brokerage reviews a renewal list and finds a deadline two days earlier than her own count. She wants to know why it differs and how far to trust it.

The renewal-tracker skill, part of the commercial-legal plugin in Anthropic's claude-for-legal GitHub repository, records both dates in its register. `cancel_by_calendar` is the raw arithmetic, the term end minus the notice period. `cancel_by_effective` is the last business day on which notice is effective. `cancel_by_roll_note` explains any difference:

```yaml
cancel_by_roll_note: "rolled back from Sunday 2026-11-01; verify against contract's business-day definition"
cancel_by_provenance: "[model calculation — verify against the notice clause]"
```

Every computed `cancel_by_effective` carries that `cancel_by_provenance` tag, so the verify flag travels with the date itself rather than with surrounding prose. The tag directs her to check the date against the notice clause.